Four IDs copied from the Claude Console are lying in a notes file, and the developer of a board-game rules helper has a working `fetch_jwt_svid` function. What remains unclear is the name of each argument and where its value should come from.

For Workload Identity Federation with Idira Secure Workload Access (SWA), the Anthropic Python SDK takes them in `WorkloadIdentityCredentials`. Set the IDs as environment variables on the workload, then pass five arguments:

```python
import os
import anthropic
from anthropic import WorkloadIdentityCredentials
from spiffe import JwtSource  # pip install spiffe

jwt_source = JwtSource()


def fetch_jwt_svid() -> str:
    return jwt_source.fetch_svid(audience={"https://api.anthropic.com"}).token


client = anthropic.Anthropic(
    credentials=WorkloadIdentityCredentials(
        identity_token_provider=fetch_jwt_svid,
        federation_rule_id=os.environ["ANTHROPIC_FEDERATION_RULE_ID"],
        organization_id=os.environ["ANTHROPIC_ORGANIZATION_ID"],
        service_account_id=os.environ["ANTHROPIC_SERVICE_ACCOUNT_ID"],
        workspace_id=os.environ.get("ANTHROPIC_WORKSPACE_ID"),
    ),
)
```

`identity_token_provider` is the function that fetches the JWT-SVID, SWA's short-lived identity token. The rule, organization and service account IDs are read with `os.environ[...]`, while `workspace_id` is read with `os.environ.get`.